When the middle mouse button is the one to press, the Claude Messages API has a tool for it in the `computer` toolset. The click goes to the (x, y) pixel position given in `coordinate`, and leaving `coordinate` out makes the click happen wherever the cursor already is. This tool is named `middle_click`, and the type of its input object is `ComputerMiddleClickInput`.

```
name: "middle_click"
input: ComputerMiddleClickInput
```